A hobbyist building a birdwatching trip planner sees two new model names, Claude Fable 5.2 and Claude Mythos 5.2, and wonders whether she has to apply somewhere before trying either one.

For Claude Fable 5.2 she doesn't. It's open to all customers on the Claude API, and she selects it by ID, shown here in Python:

```python
model = "claude-fable-5-2"
```

Claude Mythos 5.2, with the ID `claude-mythos-5-2`, is different. Only organizations verified through Anthropic's verification programs, such as the Cyber Verification Program, can use it. An organization that wants access either applies to the program that covers its use case or contacts its account team.

Claude Mythos 5.2 has the same capabilities as Claude Fable 5.2, so her planner can go ahead on the generally available model.